A museum educator adds a DOCX exhibition guide to the Files section of her Claude project, the area that keeps files available across conversations. She then asks about the floor diagram in the guide, and Claude can discuss only the written descriptions.

This follows from how Claude handles project files: it extracts text only, with multimodal PDFs as the exception. The wording of her DOCX guide comes through and the diagram doesn't.

To make use of the exception, she can save the guide as a PDF and upload that version to the project. The file has to stay within the 30MB project limit, and Claude analyzes visual elements only in PDFs of 100 pages or fewer.